**Worked example: a direct query with policy-monitor**

A team plans a change to its onboarding emails and wants to know what it means for the privacy policy. It uses the policy-monitor skill from the `privacy-legal` plugin in the anthropics/claude-for-legal repository and describes the plan as the argument:

```
/privacy-legal:policy-monitor "We want to start using behavioral data to personalize onboarding emails"
```

The description selects direct query mode. Had the command been run bare or with `--sweep`, it would have crawled saved outputs instead.

**Loading state.** The skill directs Claude to the plugin's config, `~/.claude/plugins/config/claude-for-legal/privacy-legal/CLAUDE.md`. There, `## Regulatory footprint` (inside `## Who we are`) names the regimes in scope, which may include GDPR, CCPA/CPRA and other state consumer privacy laws, GLBA, HIPAA, FERPA, COPPA, VPPA or CPNI. `## Privacy policy commitments` holds the commitments extracted from the published policy, and `## Outputs` gives the policy document's location along with the outputs folder path and last sweep date. Because the listed commitments are only a summary, Claude is told to read the actual policy document, which governs any suggested edits.

**Comparing.** The proposed practice is parsed and diffed against the policy on six points: data categories, purposes, third parties, retention, user rights and disclosure.

**Reporting.** Items come back as covered, missing or conflicting. Every gap receives suggested language, and the output includes a timing recommendation. Like all of the plugin's output, it is a draft for attorney review.

**Related commitments.** The skill also says that in-product consent flows, including onboarding consents, settings toggles and "we've updated our policy" dialogs, should match the policy, since they show what the user agreed to. Sector notices under GLBA, HIPAA, FERPA and COPPA have separate update and consistency requirements.